# One conversation or many requests: where the answer arrives

Two calling styles in the Anthropic TypeScript SDK deliver their output in different places.

The first is the beta tool runner, which passes the model's inputs to tools and their results back. Awaiting it yields a final message. With tools from a Model Context Protocol (MCP) server, where `mcpClient` is a connected MCP client and `mcpTools` is the SDK's beta converter, a complete run is:

```typescript
const { tools } = await mcpClient.listTools();
const finalMessage = await client.beta.messages.toolRunner({
  model: "claude-opus-5-6",
  max_tokens: 1024,
  messages: [{ role: "user", content: "Use the available tools" }],
  tools: mcpTools(tools, mcpClient)
});
console.log(finalMessage.content);
```

The second is batch processing, under `client.messages.batches`. Submitting and reading are separate steps. A Message Batch takes an array of requests, each labeled by a `custom_id` and carrying exactly the `params` of a standard Messages API call:

```typescript
const batch = await client.messages.batches.create({
  requests: [
    {
      custom_id: "my-first-request",
      params: {
        model: "claude-opus-5-6",
        max_tokens: 1024,
        messages: [{ role: "user", content: "Name a river" }]
      }
    },
    {
      custom_id: "my-second-request",
      params: {
        model: "claude-opus-5-6",
        max_tokens: 1024,
        messages: [{ role: "user", content: "Name a mountain" }]
      }
    }
  ]
});
```

Results become accessible once the batch has been processed, which `processing_status === 'ended'` indicates. The program then passes the batch's ID to `results()` and iterates with `for await`. The content sits at `entry.result.message.content`, behind a check of the result type:

```typescript
const results = await client.messages.batches.results(batch.id);
for await (const entry of results) {
  if (entry.result.type === "succeeded") {
    console.log(entry.result.message.content);
  }
}
```